**Telling Claude Desktop on 3P which model a gateway alias stands for**

A gateway routing alias is an ID that Claude Desktop on third-party (3P) may be unable to match to a Claude model. Once the administrator names the underlying model, the picker displays the **Effort** control belonging to it. Chats, tasks, and Code sessions that go through an LLM gateway also take on the named model's context window as their assumed window, on an entry without `supports1m`. The name goes in the `behavesAs` field of the alias's `inferenceModels` entry.